**When Claude Code sends the open file's path in VS Code**

Right after VS Code starts or reloads, the path of the file you have open travels with the next message you send to Claude, with no click in the file needed first. Earlier versions waited for such a click. Anthropic made this change to the VS Code extension in Claude Code 2.1.334. Anyone who does not want the path attached can switch the behavior off with the `claudeCode.attachOpenFile` setting.